**Not eligible yet**, shown as the decision on the Enterprise Frontier Safeguards (EFS, in beta) application page in Anthropic's Verification Portal, has two possible meanings: Anthropic didn't approve the application, or the approval ended. What a company that applied from a vendor's link does next depends on the page. If it says when the company can apply again, wait until then and click **Apply again**. If it doesn't, click **Contact support**.